**Worked example: a manual Zoom RTMS handshake for audio and transcript**

Suppose a backend wants live audio and speech-to-text from Zoom Realtime Media Streams (RTMS) without using the SDK. The zoom-rtms skill in the partner-built Zoom plugin (repository anthropics/knowledge-work-plugins) shows the opening moves.

First comes the webhook. The handler must return HTTP 200 immediately, before it connects, because Zoom retries a delayed webhook and the retries create duplicate connections.

```javascript
const RTMS_EVENTS = ['meeting.rtms_started', 'webinar.rtms_started', 'session.rtms_started'];

app.post('/webhook', (req, res) => {
  res.status(200).send();
  const { event, payload } = req.body;
  if (RTMS_EVENTS.includes(event)) {
    connectToRTMS(payload);
  }
});
```

Next is the signature: an HMAC-SHA256 of the client ID, an ID value and the stream ID joined by commas, keyed with the client secret and encoded as hex. The ID value is `meeting_uuid` for meetings and webinars and `session_id` for Video SDK.

The backend also computes `media_type`, a bitmask built with bitwise OR from Audio = 1, Video = 2, Screen Share = 4 (separate from video), Transcript = 8, Chat = 16 and All = 32. Audio plus transcript is `1 | 8`, or 9.

```javascript
const WebSocket = require('ws');
const crypto = require('crypto');

function generateSignature(clientId, idValue, streamId, clientSecret) {
  const message = `${clientId},${idValue},${streamId}`;
  return crypto.createHmac('sha256', clientSecret).update(message).digest('hex');
}

function connectToRTMS(payload) {
  const { server_urls, rtms_stream_id } = payload;
  const idValue = payload.meeting_uuid || payload.session_id;
  const signature = generateSignature(CLIENT_ID, idValue, rtms_stream_id, CLIENT_SECRET);

  const signalingWs = new WebSocket(server_urls);

  signalingWs.on('open', () => {
    signalingWs.send(JSON.stringify({
      msg_type: 1,
      protocol_version: 1,
      meeting_uuid: idValue,
      rtms_stream_id,
      signature,
      media_type: 9
    }));
  });
}
```

The signaling WebSocket opens to the payload's `server_urls`, and `msg_type: 1` marks the handshake request. Note that the `meeting_uuid` field carries the session ID when the stream comes from Video SDK. The backend then handles the responses and connects to the media WebSocket.